A junior developer at an appliance maker has her first support-chat ticket and no idea what order to write things in. Her draft opens the chat window first and wires up the event handlers afterward.

The partner-built Zoom plugin for Claude, in Anthropic's knowledge-work-plugins repository, gives a canonical lifecycle for a Zoom Contact Center integration. It has seven steps:

1. Initialize context.
2. Determine active engagement context.
3. Build/init channel service/client.
4. Register callbacks before launching UI.
5. Start channel view.
6. Process status/context events.
7. End and cleanup.

Her draft has steps 4 and 5 reversed. Callbacks, the functions that receive events, are registered before the UI launches, in line with the plugin's advice to subscribe early. A channel here is Chat, Video, ZVA, or Scheduled Callback. She reorders her code and adds the end-and-cleanup step.